The international transfers items in the DPA checklist of Anthropic's compliance-check skill (legal plugin) start by verifying that a Data Processing Agreement identifies a transfer mechanism: SCCs, an adequacy decision, BCRs or another valid mechanism. These are the safeguards the skill names for GDPR transfers outside the EEA. If SCCs apply, the checklist looks for the current EU SCCs, the June 2021 version, and for the appropriate module: C2P, C2C, P2P or P2C. Outdated SCCs are treated as an invalid transfer mechanism, and the standard position requires the 2021 version. The skill is not legal advice.